**Decision guide: which credential reads a federation issuer in the Claude API?**

Get Federation Issuer is the Claude API call that retrieves one federation issuer, meaning one external OIDC identity provider that the organization has registered. It is among the beta organization endpoints, and its route is `GET /v1/organizations/federation_issuers/{federation_issuer_id}`. Before writing the request, settle which credential will authorize it.

| Credential | Accepted? |
|---|---|
| Admin API key | No |
| OAuth access token with `org:admin`, from `ant auth login --scope org:admin` | Yes |
| OAuth access token with `org:admin`, from a workload identity federation (WIF) rule | Yes |

*You already hold an Admin API key.* Set it aside for this call. The word "admin" appears both in the key's name and in the required scope, but the two credentials are not interchangeable, and the endpoint does not accept the key.

*You have an OAuth access token but are unsure of its scope.* The endpoint requires `org:admin` specifically. Signing in with the scope named on the command line produces a suitable token:

```bash
ant auth login --scope org:admin
```

*Your organization has a WIF rule that yields an `org:admin` token.* A token from that rule is also valid for the endpoint.

Both accepted routes end in the same kind of credential, which is sent in the `Authorization: Bearer` header along with the ID of the issuer in the path.